A desktop support lead rolled a small change out to staff laptops so their Claude usage metrics would suit a collector that accepts only cumulative values. Soon after, she found that network restrictions and other policy no longer applied in some Claude Desktop sessions signed in through the company's Claude apps gateway.

She had added `OTEL_EXPORTER_OTLP_METRICS_TEMPORALITY_PREFERENCE` with the value `cumulative` to the `env` block of each machine's managed settings. That change needs a companion setting in the highest-priority source on the same machine: `parentSettingsBehavior: "merge"`.

Without it, Code tab sessions under a `cli` policy lose the egress allowlist. Those sessions and Cowork sessions also lose other policy that Claude Desktop passes to them as parent settings. She adds the setting on every machine whose managed settings carry the variable. For a Code tab session under a `cli` policy over SSH, that machine is the remote host.